**`toolChoice: {mode: "none"}` in MCP sampling**

`toolChoice` with `mode` set to `"none"` is one way for a Model Context Protocol (MCP) server to force a final result from the LLM. In the sampling tool loop, the server repeatedly runs requested tools and sends the results back through the client. It might cap the maximum number of iterations and, on the last one, include this in the params of `sampling/createMessage`:

```json
"toolChoice": { "mode": "none" }
```

Tool-enabled requests require the client's `sampling.tools` capability. Sampling is deprecated as of protocol version `2026-07-28`; new implementations SHOULD NOT adopt it.